**How is the sample pull request review workflow for the Claude Code Base Action set up before it posts anything?**

The README's example triggers on `pull_request` events of types `opened` and `synchronize`, runs on `ubuntu-latest`, and checks out the code with `actions/checkout@v6` and `fetch-depth: 0`. It then runs the action in a step with `id: code-review`, whose prompt requests a markdown review covering code quality, potential bugs and performance issues.

```yaml
on:
  pull_request:
    types: [opened, synchronize]

jobs:
  code-review:
    runs-on: ubuntu-latest
    steps:
      - name: Checkout code
        uses: actions/checkout@v6
        with:
          fetch-depth: 0

      - name: Run Code Review with Claude
        id: code-review
        uses: anthropics/claude-code-base-action@beta
        with:
          prompt: "Review the PR changes. Focus on code quality, potential bugs, and performance issues. Suggest improvements where appropriate. Write your review as markdown text."
          claude_args: '--allowedTools "Bash(git diff --name-only HEAD~1),Bash(git diff HEAD~1),Read,Glob,Grep,Write"'
          anthropic_api_key: ${{ secrets.ANTHROPIC_API_KEY }}
```

For untrusted input such as fork pull requests, the README directs you to `anthropics/claude-code-action` instead.